Most Enterprise Admin API keys for a Claude Enterprise organization are finished with a click on **Create**, once **Create key** has been clicked and a name and scopes have been entered. A further button, **Confirm and create key**, must be clicked when the chosen scopes include `delete:compliance_user_data`. All of this happens signed in to claude.ai, in the **Keys** section found by opening **Organization settings** and then **API**, which is the API settings page at https://claude.ai/admin-settings/api-access.